**Q: My understanding is that the Clinical Trial Protocol skill skips its device regulatory research when the intervention is a drug. Correct?**

Correct. In the Clinical Trial Protocol skill from Anthropic's anthropics/healthcare repository, the device-specific regulatory research runs only if `intervention_type` in `waypoints/intervention_metadata.json` is "device". Drugs and biologics have a separate regulatory research step of their own. For a device, the workflow opens with Step 2A.1, device classification, where Claude queries the FDA Product Classification Database. Step 2A.2 follows with the pathway decision, which uses the device class to choose the research track.